Every transaction at a corporate practice group triggers the same long sequence of steps before a report reaches the partner. The group's legal operations manager wants that routine work handled by software, while decisions that need a lawyer's judgment remain with the lawyers.

That division of labor is how the Claude Marketplace listing for Harvey, a legal AI platform powered by Claude, presents its workflow automation feature. Users set up agents to handle multi-step tasks, and the listing gives three examples: due diligence reports, disclosure reviews, and regulatory filings. It draws the line between people and product in one sentence: "Your team handles the judgment calls; Harvey handles the rest." The manager would set up an agent for the due diligence report, and the lawyers would keep the judgment calls.